Video editors use a soundtrack-finder agent that already splits big briefs among copies of itself. To cut costs, its developer plans to swap those copies out for a cheap catalog-reading helper, then hesitates: some briefs include a hard sub-analysis, like matching mood across a whole series, that deserves the full model.

No swap is needed in Claude Managed Agents (beta). The low-cost worker is created as a separate agent with its own `client.beta.agents.create` call and is then listed in the coordinator's roster alongside `{"type": "self"}`, the entry that allows copies. In Python, with `worker` being an agent on `claude-haiku-5-5`:

```python
multiagent={"type": "multiagent_20261001",
            "subagents": {"type": "enabled",
                          "predefined_agents": [worker.id, {"type": "self"}]},
            "workflows": {"type": "enabled"}}
```

The coordinator's `system` prompt can then send reading-heavy questions to the worker, reserve copies for sub-analyses that need full capability, and say when to start a workflow run for jobs with many pieces.